A hotel group stored two tokens for its reservations service, one for `*.example.com` and one for `api.example.com`. Someone then added a rule allowing that same traffic. The developer can't tell which token Claude's requests carry, and in certain channels they carry none.

The Claude Tag API (beta, Claude Enterprise only) accepts these overlaps, and they have consequences. If more than one Bundle credential matches a request, Claude Tag sends whichever ranks first in the order of precedence. Among credentials on the same level, there is no way to pick the winner.

The missing tokens point to the added rule. When an allow entry and a credential both match, the request can lose its credential in some channels. The hotel group should remove the allow entry covering those requests and narrow the hosts or paths so that one credential matches each request.